**A well-formed effort message that still gets a 400**

The `system` message has empty `content`, its `output_config.effort` holds the new level, the model is supported, and the Claude API rejects the request anyway. A likely gap is the opt-in: per-message effort is a beta, and it needs the `mid-conversation-output-config-2026-07-01` header. Without that header, the 400 response identifies the `system` message by its index in `messages`, written here as `N`, and reads `messages.N.output_config: Extra inputs are not permitted`.